**Client ID Metadata Document (CIMD)**

A Client ID Metadata Document (CIMD) is a JSON document that a Model Context Protocol (MCP) client hosts at an HTTPS URL, using that URL as its `client_id`. The authorization server fetches and validates the document when it receives an authorization request. These rules apply:

- The URL must use `https` and contain a path, such as `/oauth/client-metadata.json`.
- The document must contain at least `client_id`, `client_name` and `redirect_uris`.
- The `client_id` inside the document must match the URL exactly.